**Setup phases of the On-Call Kit**

Setup for Anthropic's On-Call Kit (anthropics/oncall-kit) runs in five gated phases: Phase 0 Discover, Phase 1 Mine, Phase 2 Interview, Phase 3 Validate and Phase 4 Install. Shadow mode follows, a trial during which Claude's diagnoses go to a review channel until they prove reliable. A gate is a hard stop: Claude delivers the phase's output and waits for a human to sign off. Nothing activates before Phase 4, and nothing pages anyone until after shadow mode.